**Questions and answers: scope and fit in the ip-legal cold-start interview**

*Which kinds of IP work can a user declare?*
The cold-start interview of the IP Counsel plugin (ip-legal), published in Anthropic's claude-for-legal repository, lists five areas in Part 1 plus "All of the above." They are trademark (clearance, prosecution, enforcement, brand watch), patent (FTO or freedom-to-operate work, infringement triage, portfolio maintenance), copyright (registration, DMCA, licensing, fair use triage), trade secret (classification, misappropriation response, policy) and open source (license compliance, copyleft obligations, outbound OSS).

*Does the patent option include drafting claims?*
It does not. The interview states the limit beside the patent choice: "Not claim drafting — this plugin doesn't go there."

*Does a light or heavy workload change the interview?*
Claude is told to follow up once about rough monthly volume, counting whatever dominates: clearance requests, enforcement matters, portfolio actions or clause reviews. The answer is stored in the practice profile as context rather than as a gate. Its effect is on the cadence of the ip-renewal-watcher agent, and the posture questions stay the same.

*What if the user's practice matches none of the standard settings?*
The cold-start-interview skill anticipates cases such as maritime, military justice, tribal court, a pro bono panel, academic consulting, amicus-only work, public international law and international arbitration. It tells Claude to build the profile from the user's own free-form account and to flag each template field as filled, adapted or left empty. The skill's stated view is that a sparse profile built from what is actually true beats one built from a forced fit.